A team lead running a customer support agent on the Claude API wants to know how a saved note about refund rules changed over a month, and which session made each edit. Her team had started keeping its own change log in a separate table.

The Claude API's beta memory stores already keep this record as memory versions. A memory version, the `BetaManagedAgentsMemoryVersion` object, is one entry in a memory's history. It records a single change together with who made it. Every change to a memory adds exactly one version, so five edits to a note produce five versions.

To look at one of them, she calls `GET /v1/memory_stores/{memory_store_id}/memory_versions/{memory_version_id}`. The documented example response shows an `operation` field, with the value `"created"`, and a `created_by` object that names a session.